The lite report, which the claude-api skill generates with `build-report-lite.mjs`, needs a short check before handover. Confirm that the header gives the expected variant count and case count, then confirm that each per-variant column contains numbers. An empty column has two possible causes: the runner's `grade` value is not a dict of the form `{metric_id: number}`, or every rep (repeated run of a case) ended with a non-ok `status`.